In Claude Platform's beta set, fallback credit (header `fallback-credit-2026-07-01`) is the one aimed at paying twice to cache a conversation. It applies after a request is refused and then resent to a different model, called the fallback model. Prompt tokens that the refused request had read from its cache are charged on the retry at the fallback model's cache read price, where they would otherwise cost its cache write price. Each model has its own read price, so the saving varies with the model chosen. No fee is added for using the feature.